# Worked example: a first session with the MCP Inspector web client

Priya is building an MCP server and wants to learn the Inspector before testing it. She runs:

```bash
mcp-inspector --web
```

She opens the URL that the launcher prints and arrives at the Servers screen, the web client's entry point. Because this is her first launch, the default catalog at `~/.mcp-inspector/mcp.json` has been seeded with three rows: a filesystem server scoped to `/tmp`, the canonical "everything" reference server, and the MCP org's hosted example server (Streamable HTTP, with OAuth via dynamic client registration). A colleague who started with the CLI or TUI would have had an empty catalog. Every row shows Priya the transport, the connection state and a control that opens per-server settings.

The default catalog is editable, so she adds her own server. A list loaded with `--catalog <path>` would be editable too, and seeded with the same samples if the file were missing.

Her server asks the client which directories it may use, as `@modelcontextprotocol/server-filesystem` does when it calls `roots/list`. She fills in **Roots** in Server Settings, which sets what the Inspector advertises via the `roots` client capability.

Her server also paginates its tools, yet they appear as one list. **Fetch Lists One Page at a Time** is off, so pages are auto-aggregated on connect. After she turns it on, only page 1 loads, with **Load next page** and an *N pages loaded* status. For comparison, the `test-servers/configs/pagination-http.json` fixture serves 12 tools, resources and prompts in three pages each.